Between "Lead Maintainers (BDFL)" and "Decision Process" in `docs/community/governance.mdx` is the planned position for two additions to Model Context Protocol (MCP) governance. One, Succession, covers how a departing Lead Maintainer is replaced; the other, Amendment, covers how the governance structure is changed. Adding both at that spot upon acceptance is the reference implementation described by SEP-2085, "Governance Succession and Amendment Procedures," created 2025-12-05 and now preserved in Final status as a record of the accepted design.